**Q: We're on a Team plan. My labmate at another institute can comment on figures in Claude Science and edit LaTeX, but I see none of that. Is my account broken?**

More likely an organization setting is off. On Team and Enterprise plans, three Claude Science features depend on **Artifacts** being turned on: the interactive viewers for results, comments, and the LaTeX editor. If you don't see them, ask an Owner of your organization to check **Organization settings > Artifacts** (claude.ai/admin-settings/artifacts).